Input, call pattern, output and the user's view: these four areas organize a reading of Claude API code for speed problems. For input, check the content of every request and its caching. For call pattern, count the calls per task and note the work done in the gaps. For output, include the model's thinking as well as its visible text. For the user's view, find out what appears during the wait. Together they make up the code review step of a latency profile.